The KYC Screener, where KYC stands for know your customer, is the operations and onboarding agent in Claude for Financial Services, Anthropic's `anthropics/financial-services` repository. It parses onboarding documents, runs the rules engine and flags gaps. The repository's README states that its agents do not approve onboarding and that every output is staged for human sign-off.